**Installs that work at the office and fail at home**

On campus, Kenji's package installs with Claude go through every time. On the days he works from his apartment, the same requests fail. He is a transport modeler using Claude Science in Claude, with code running in the virtual machine on his own computer, and his university's package mirror is saved in the settings. A package mirror is an organization's own server for Python and conda packages.

In the virtual machine, installs fail when the saved mirror can't be reached, for example when you're off your organization's VPN. If the university's mirror is reachable only on campus or over its VPN, that explains the pattern. Kenji should connect to the VPN so that the mirror is reachable, then ask Claude to install the package again.